**Q: I've searched Cloud Audit Logs for the Claude Tag agent's subject and there's nothing there at all. Doesn't Google log this automatically?**

It doesn't. Google keeps those logs off by default, so the entry that shows the subject, the identity-token value that identifies the Claude Tag agent, may never have been written. For a Google Cloud identity connected through federated agent access, turn on Data Access audit logs for two APIs: the Security Token Service API and the API that Claude calls. Then have Claude send the request again and look for the subject in the entry for the sign-in. Before adding it to a rule, check that it starts with your **Subject prefix**, `wimse://identity.anthropic.com/org/<your organization ID>/agent/`. If you still can't find it, contact Anthropic.